A reliability engineer at a video streaming company wants a wall display of token use and cost, broken out by machine, that updates while colleagues work in Claude Code and Cowork. She wonders whether to fetch session transcripts repeatedly and derive the numbers.

Streaming telemetry fits better. Cowork's OpenTelemetry logging and Claude Code monitoring send per-event telemetry, including token, cost, and host metadata, to a collector that her team runs. The data flows as activity occurs, which is what a live display needs.

The Claude Compliance API follows a pull model. It returns retained per-session transcripts from Anthropic when asked, and it works with an organization's existing Compliance Access Key. For Claude Enterprise data, it is the choice when someone later wants to look up a particular session. The live display belongs on the OpenTelemetry stream.